A developer who needs quicker output from Claude Fable 5.2 or Claude Mythos 5.2, and accepts premium pricing for it, can get as much as a 2.5x speedup through fast mode. The option applies to Messages API requests. Microsoft Foundry provides fast mode for these models as a separate deployment. It is also offered on both versions of Claude Models on Google Cloud, the Anthropic managed one and the Google managed one, and on the Claude API.